An IT administrator at a retail chain has been asked to write down what each Claude add-on can call before the people analytics team starts using it. For Visier, the answer is on its Claude marketplace listing, which names eight tools:

```
search_metrics
search_analytic_objects
search_dimensions_for_metric
search_dimensions_for_analytic_object
search_filter_dimension_members
search_analytic_object_properties
aggregate_metric_values
list_analytic_object_property_values
```

Six of the names begin with `search_`, and they refer to metrics, analytic objects, dimensions, filter dimension members and analytic object properties. The remaining two are `aggregate_metric_values` and `list_analytic_object_property_values`. He copies all eight into his inventory. Beside them he records the purpose that the Visier listing gives, which is asking Vee questions about people and work data in Visier, along with its condition that a Vee subscription is required.